Grace, a support lead following an outage at a fintech startup, wants to know whether error rates are falling. Paragraphs of numbers from earlier incidents were hard for her to read at a glance.

Throughout Anthropic's claude-tag-oncall plugin, the oncall skills for @Claude in Slack, trends are shown as charts rather than prose. The rule applies across the plugin instead of belonging to a single skill. Two of its report formats build a chart in explicitly: the situation report from `incident-sitrep`, posted while an incident is live, includes one chart, and so does the one-screen summary from `incident-postmortem`, written once the incident is over.

Grace can ask "@Claude sitrep" in the incident channel and expect any trend in the update to appear as a chart.